The regulatory-legal plugin in Anthropic's claude-for-legal repository has structured feed support for US federal agencies (through the Federal Register API), the SEC, the FTC and the CFPB. State regulators and EU data protection authorities (DPAs) have no automatic feed and are supported through RSS URLs that the user provides or through manual entry. Non-US regulators outside the EU DPA table require manual entry or user-provided feeds.